**Multi-repository sessions in Claude Managed Agents**

A Claude Managed Agents session (beta) can mount several GitHub repositories at once. Every repository is its own resource, with its own URL, mount path and authorization token. In this Java SDK example, `org/frontend` is mounted at `/workspace/frontend` and `org/backend` at `/workspace/backend`:

```java
import java.util.List;

var resources = List.of(
    SessionCreateParams.Resource.ofGitHubRepository(BetaManagedAgentsGitHubRepositoryResourceParams.builder()
        .url("https://github.com/org/frontend")
        .mountPath("/workspace/frontend")
        .authorizationToken("ghp_your_github_token")
        .build()),
    SessionCreateParams.Resource.ofGitHubRepository(BetaManagedAgentsGitHubRepositoryResourceParams.builder()
        .url("https://github.com/org/backend")
        .mountPath("/workspace/backend")
        .authorizationToken("ghp_your_github_token")
        .build()));
```